# Worked example: three findings through "Suggest patches"

Suppose a developer has a report from the Claude Security plugin for Claude Code and chooses the plugin's "Suggest patches" job, which converts findings into patch files for the developer to apply at a time of their choosing.

**A stale start.** The developer picks an existing report, but it no longer describes the current code. The plugin says the report has gone stale and does not patch from it, because it will not draft a fix against code the scan never saw. The developer takes the other route, in which the job runs a fresh scan first. Assume that scan reports three findings.

**The bar.** A patch is written only when an independent review can vouch for three things: the change addresses that one finding, it introduces no new vulnerability, and it leaves the code's behaviour otherwise unchanged.

**First finding.** The review vouches for all three, so a patch is written.

**Second finding.** The drafted fix changes which inputs the code accepts. The plugin counts that as a behaviour change, so the review cannot vouch for all three points. The developer receives a short note explaining why instead of a patch.

**Third finding.** The review vouches for all three but marks the patched code as exercised by none of the project's tests. The patch is written, and it notes that no project test of it was run. Its behaviour claim rests on review, not on a test run.

**The output.** The patches land in the report's `patches/` folder, each named in the form `F<n>.patch`, along with an index. Beside each patch is a short note on the change and on how to apply it:

```
git apply CLAUDE-SECURITY-<ts>/patches/F<n>.patch
```